The manager of a theater box office asks a simple thing: on which dates was the seat-exchange assistant changed this season? The developer has been piecing the answer together from old chat messages.

Because the assistant is a Claude Managed Agents agent, each changed configuration exists as a numbered version with a timestamp. A short program with the Anthropic Go SDK prints one line per version:

```go
iter := client.Beta.Agents.Versions.ListAutoPaging(ctx, agent.ID, anthropic.BetaAgentVersionListParams{})
for iter.Next() {
    version := iter.Current()
    fmt.Printf("Version %d: %s\n", version.Version, version.UpdatedAt.Format(time.RFC3339))
}
if err := iter.Err(); err != nil {
    panic(err)
}
```

Two fields of each item matter here. `Version` is the integer version number, which is why it is printed with `%d`. `UpdatedAt` is a timestamp for when that version was last updated, and `Format(time.RFC3339)` turns it into text for the `%s` verb.